`"is_error": true` on a `tool_result` block signals a failed call, and the format is identical for the Claude API's bash tool (`bash_20250124`) and text editor tool (`text_editor_20250728`):

```json
{"type": "tool_result", "tool_use_id": "...", "content": "<error text>", "is_error": true}
```

Both tools are client-executed, so it is the developer's application that detects the failure, puts the error text in `content` and sends the block back. Reporting the failure this way lets Claude recover.